**Can my Claude Console org call the cost and usage endpoints of the Claude Enterprise Analytics API?**

No. Those endpoints are available to Claude Enterprise (claude.ai) organizations, which call them with an Analytics API key, and they are not available to Claude Console organizations. They are also legacy. A Console organization has two alternatives: the Usage and Cost Analytics API (beta), or the legacy Usage and Cost API. Both take an Admin API key or another Admin API credential when called by a Console organization, and the beta API is the one recommended for new integrations.